Staying under every per-minute cap does not mean that Claude API usage is unbounded over a longer period. Cost is capped separately, month by month: each usage tier has a maximum monthly cost that an organization can incur for API usage. That maximum is the spend limit. It is enforced alongside rate limits, which deal with requests per minute and tokens per minute instead of money.